**Which charts can the Claude Financial Data Analyst quickstart draw?**

Six types, which Claude generates based on the context and the data being analyzed. Line charts show time series data and trends. Bar charts handle comparisons of a single metric, and multi-bar charts compare multiple metrics. Area charts are for volume or quantity over time, while stacked area charts show component breakdowns. Pie charts cover distribution analysis. In this app from Anthropic's claude-quickstarts repository, which uses Claude Haiku 4.5 and Claude Sonnet 5.5, these six make up the interactive data visualization feature listed in the README.